`.defaultConfig(...)` and `.addConfig(...)` configure the agent toolset of Claude Managed Agents (beta) on the `BetaManagedAgentsAgentToolset20260401Params` builder in the Anthropic Java SDK. `defaultConfig` sets the toolset's default permission policy, here `BetaManagedAgentsAutoPolicy`. Each `addConfig` call configures one tool. Below, `enabled(false)` turns off `web_fetch` and `web_search`, which should be enabled only when the job as described needs the web.

```java
BetaManagedAgentsAgentToolset20260401Params.builder()
    .defaultConfig(BetaManagedAgentsAgentToolsetDefaultConfigParams.builder()
        .permissionPolicy(BetaManagedAgentsAutoPolicy.builder().build())
        .build())
    .addConfig(BetaManagedAgentsWebFetchToolConfigParams.builder().enabled(false).build())
    .addConfig(BetaManagedAgentsWebSearchToolConfigParams.builder().enabled(false).build())
    .build()
```